**Q: I'm worried that a scheduled prompt will barge in while Claude Code is halfway through a long answer. Does it interrupt?**

It doesn't. A session-scoped scheduled prompt, such as a `/loop` iteration or a one-time reminder, fires between your turns and not while Claude is mid-response. Claude Code's scheduler checks every second for tasks that are due and enqueues them at low priority. When a task comes due while Claude is busy, its prompt waits until the current turn ends. The practical effect is that a long turn can push a scheduled run past its due time, while the work in progress carries on uninterrupted.